Last month's index holds 1024-dimensional vectors from Voyage AI's `voyage-code-4`, and the team now wants smaller ones. The stored vectors can be shortened in two steps: retain the leading dimensions and drop the rest, then normalize each truncated vector once more. This works for Voyage AI models supporting multiple output dimensions because their representations run from coarse to fine inside one vector, the result of Matryoshka learning.